Four values, `critical`, `error`, `warning` and `info`, are available for marking how severe a PagerDuty alert event is. The chosen one is written within the `payload` of the Events API v2 `/v2/enqueue` body, in the field called `severity`, according to the claude-tag-plugins `pagerduty-api` skill. An event marked as a warning would include this fragment:

```json
"payload": {
  "severity": "warning"
}
```